On a transit authority's internal portal, a badge reads "Claude produced nothing here" whenever a claude.ai chat has no entries in `artifacts`. Planners point to chats where Claude plainly built something or wrote a long report.

The `artifacts` array on a Compliance API chat message is not a full inventory of Claude's output. Two things can be absent from it. Code artifacts, whose IDs begin with `cart_`, are never in the array; the List code artifacts endpoint returns them, without identifying the chat that each came from. A report from Claude's Research feature can also be missing, and in that case its text is in the message's `content`.

The portal should therefore drop the badge's claim and keep each message's `content` from Get chat messages, so that such reports are shown. Files made through tool use are listed separately in `generated_files`. These endpoints are limited to Claude Enterprise organizations.